Google, Apple or email: these are the three ways to sign in to the free account that a travel plugin requests before it can be used from Claude. Once that account is connected, the user runs searches, sets alerts and keeps saved lists within Claude itself. The account and the plugin both carry the name SlickTrip.